**Minimum CLI version for `ant beta:sessions connect`**

The command `ant beta:sessions connect` has one version requirement: the `ant` CLI must be at release 1.32.0 or newer. The command links a terminal to an existing Claude Managed Agents session so that you can follow its transcript live and step in, and with `--web` it opens the Claude Console's session viewer in a browser. The same minimum applies with or without that flag. If your installed CLI is older, update it before connecting.